Before a sprint starts, a developer at a meal-kit company lists what he must request from colleagues. His allergy-label checker on App Engine will reach the Claude API with its Google identity, and he does not want to discover a missing permission halfway through.

For Workload Identity Federation (WIF), which swaps a Google-signed identity token for a short-lived Claude API access token, the list has two requests.

From the Google Cloud administrator, he needs a user-managed Google service account attached to the workload. The Compute Engine default service account does not meet the requirement.

From whoever manages the company's Anthropic organization, he needs permission in the Claude Console to create three kinds of resource: service accounts, federation issuers, and federation rules. The issuer registers Google with Anthropic, and the rule matches claims in the token and targets an Anthropic service account.